Priya has just taken over as administrator of her company's Claude Tag setup. The previous admin left a spreadsheet of "things we connected", and she doubts that it still matches reality. She wants the actual inventory from the system itself.

The Claude API has a beta organization endpoint for this, called List Bundle Credentials. In Claude Tag, a Bundle holds credentials, and this endpoint lists the ones that a given Bundle holds. It is a GET request with the Bundle's identifier in the path:

```
GET /v1/organizations/claude_tag/bundles/{bundle_id}/credentials
```

Priya replaces `{bundle_id}` with the identifier of the Bundle she inherited and sends the request to `https://api.anthropic.com`. The credentials come back in the response's `data` array, which she can compare with her spreadsheet row by row.